**Replacing guesses about a prompt with metrics**

Reading over a Claude prompt and sensing that it probably works is a guess. Objective metrics on the prompt's effectiveness replace that guess, and they come from running automated tests on the prompt. The name for this practice is prompt evaluation. A developer who needs to know, with data, whether a prompt for Claude is doing its job uses it to get the answer.